**Why a mod's message style vanishes partway through a session**

Bubbles and fonts that a Claude Code mod gave to messages in the Claude Desktop app's Code tab can show up and then go away. A likely cause is another theme call in the same session, from your mod or from a different one: either a clear, or a new theme that leaves your `style` out. Two steps fix it. Disable other mods that set a theme, and combine your colors, style, and other parts in a single call such as `$.theme.set({ colors: theme, style })`. The calls to look for are `$.theme.clear()` and any `$.theme.set` lacking your `style`.